**Checking lockfiles across a polyglot fleet**

A hotel group runs services in eight languages, all calling file methods through the SDK's beta path. A platform engineer wants to know which services still send the old `files-api-2025-04-14` header without capturing traffic.

The installed version answers the question. The beta namespace of the Files API changed in these Claude SDK releases:

| SDK | Changed in |
| --- | --- |
| C# | 12.44.0 |
| Go | 1.68.0 |
| Java | 2.59.0 |
| PHP | 0.45.0 |
| Python | 1.2.0 |
| Ruby | 1.67.0 |
| TypeScript | 0.122.0 |
| Rust | 0.1.0, the first release |

From those releases on, the beta namespace no longer sends `files-api-2025-04-14`, and it returns the same shapes as the stable namespace under `Beta`-prefixed type names. Earlier releases send the header from the beta namespace even when no beta names are passed. Any service below its listed version is still on the old behavior.